Sending raw bytes through a low-level method such as `client.post(...)` needs a different keyword after upgrading the Anthropic Python SDK from `0.x` to v1. The `body=` argument once tolerated `bytes` and emitted a deprecation warning; now whatever it receives gets serialized as JSON. An unserialized payload, or an iterator for a streaming upload, belongs in `content=`.

```python
# Before (0.x)
client.post("/v1/example", body=b"raw payload", cast_to=httpx.Response)

# After (v1)
client.post("/v1/example", content=b"raw payload", cast_to=httpx2.Response)
```